People who use Claude Code through Amazon Bedrock, Google Cloud's Agent Platform, Microsoft Foundry, or Claude Platform on AWS gained a new option for their terminal sessions, as Anthropic announced on November 23, 2026. The claude.com changelog said they could now turn on an experimental feature in which Claude merges related tool calls into a single piece of JavaScript. That feature is called Code Mode.